`mcp_oauth_validate` diagnoses why a refresh failed for an `mcp_oauth` credential, an OAuth credential for an MCP server stored in a Claude Managed Agents vault (beta, header `managed-agents-2026-04-01`). The HTTP call is `POST /v1/vaults/{vault_id}/credentials/{credential_id}/mcp_oauth_validate`. The Python SDK takes the credential ID and its vault's ID, and the result's `status` says what to do next:

```python
validation = client.beta.vaults.credentials.mcp_oauth_validate(
    credential.id,
    vault_id=vault.id,
)
print(validation.status)  # "valid", "invalid", or "unknown"
```

In TypeScript the method is `client.beta.vaults.credentials.mcpOAuthValidate(...)`.